**What comes back when `web_fetch` hits a URL I never allowlisted? Claude Managed Agents, `limited` networking.**

An error result, delivered to the agent in place of the page. Under the deny-by-default `limited` policy, the URL's host is checked against the environment's `allowed_hosts` list, even though `web_fetch` runs on Anthropic's servers. Take this policy:

```json
{
  "networking": {
    "type": "limited",
    "allowed_hosts": ["api.example.com"]
  }
}
```

A fetch for a URL on `www.example.com` produces the error result, because the bare hostname `api.example.com` matches that exact host and nothing else. The fix is to add the missing host to `allowed_hosts`, which also opens it to the sandbox. The `allow_package_managers` and `allow_mcp_servers` flags do not help, since they add no hosts for `web_fetch`.